A search that Claude made directly, or one made by code that paused partway through, produces results the developer has to return to the Claude API in the following request. For that reason the API never strips them, whatever the trimming setting says. An application can therefore ask for shorter responses without losing the blocks it needs to carry the conversation forward. The setting in question is `"response_inclusion": "excluded"` on the web search tool (`web_search_20260318` or later), and it removes only results that a completed code execution call in the same response already consumed.